**Q: Release checklist question: we ship a prompt fix to our `extractor` agent, which three other Claude Managed Agents agents list as a worker. One update call, done?**

Four calls, not one. In Claude Managed Agents (beta), `agents.update()` on `extractor` gives it a new version, but any agent that names it in `subagents.predefined_agents` or `workflows.predefined_agents` keeps using the version it listed. That holds until the listing agent itself is updated with the list sent again.

So update `extractor` first, then update each of the three listing agents, resending the list. In the resent list, name either the new version of `extractor` or no version. Sessions already created keep the versions they started with, and a version pinned in your own code needs editing as well.